It is 2 a.m. and Femi, the on-call engineer, has an alert: some requests from Claude Code sessions are failing on their way through the company's relay, and the usual log lines don't tell him why.

Claude Code's self-hosted Agent Proxy takes its log level from the environment variable `SELF_HOSTED_AGENT_PROXY_LOG_LEVEL`. There are two values, `info` and `debug`, and `info` is the default. Femi switches to `debug` and restarts the proxy, because settings are read when it starts:

```bash
export SELF_HOSTED_AGENT_PROXY_LOG_LEVEL=debug
```

The `debug` level is meant only for the time spent investigating a problem. Once Femi has found the cause, he puts the level back and restarts again:

```bash
export SELF_HOSTED_AGENT_PROXY_LOG_LEVEL=info
```

The lines go to standard error unless `SELF_HOSTED_AGENT_PROXY_LOG_FILE` names a file to append them to.